Three attempts is the default limit for fetching meeting details in the Zoom plugin's sample retry code. Only two failures lead to another pass through the loop: an HTTP 429 rate limit, and an HTTP 401 while attempts are still left. Every other error is thrown again to the caller. The function that does this is `getMeetingWithRetry`, from the partner-built guide "Meeting Details with Event Subscription". Its opening lines set the limit and call `getMeetingDetails`, the helper that requests the meeting from Zoom's REST API:

```javascript
async function getMeetingWithRetry(meetingId, maxRetries = 3) {
  for (let attempt = 1; attempt <= maxRetries; attempt++) {
    try {
      return await getMeetingDetails(meetingId);
```